A flow chart or a Gantt chart in FigJam can begin as a Claude prompt, and so can other kinds of diagram. The Claude marketplace presents this as a way to map flows with diagrams. The conversion from prompt to FigJam diagram is done by the Figma MCP server, which users add to Claude as the Figma connector.